# Which events keep `/workspace` files, and which remove them

Self-hosted Claude Managed Agents on Kubernetes stores a session's `/workspace` on its own volume, 10 GiB by the sandbox chart's defaults. The dispatcher is the component that gives each session a sandbox pod and deletes volumes. These five events affect the files differently.

**The session's pod goes away: files kept.** The volume stays, and the session's next message finds what it left.

**An AKS pool is updated to disable LocalDNS: files kept.** LocalDNS is a DNS proxy on each node that AKS might enable automatically. A sandbox that reaches it won't start in `closed` or `gateway` egress mode, so it must be off in every pool that can run sandboxes or the egress gateway. Running `az aks nodepool update` with `--localdns-config ./localdns.json` (Microsoft's template with top-level `mode` set to `Disabled`) reimages the nodes. Running commands stop, but `/workspace` survives.

**`dispatcher.retentionDays` is set: idle files can be removed.** The default, `0`, is off. With a value in `cma-values.yaml`, the dispatcher can delete a volume once the sandbox has been stopped that many days, and the next sandbox has only new clones of the session's repositories. Days stopped before the change count, so deletion can begin within about 5 minutes of applying it. Pick a number larger than the longest wait for a message plus the longest outage. The setting is no guarantee of removal, because the dispatcher can keep a volume longer; archive a session whose files must go.

**An upgrade from certain earlier releases: deleted sessions' files removed.** Some earlier releases keep the volumes of deleted sessions, and upgrading from one deletes them permanently. Copy out needed files beforehand.

**Any deletion under `Retain`: disk kept.** When the storage class's reclaim policy is `Retain`, the disk and its files outlast every deletion, an uninstall included.